**I planned to group agent activity by workspace, since every deployment or session event should come with a workspace ID. Is that safe?**

Not without a fallback. Agent deployment and agent session activities in the Claude API's compliance feed, `GET /v1/compliance/activities`, do define a `workspace_id` field, but its type is an optional string or null. An activity such as `platform_agent_deployment_created` or `platform_agent_session_created` can therefore arrive with the field absent or set to null. Give your grouping a bucket for events with no workspace, and avoid making the column mandatory in your own storage. If you need a key that is required, use `deployment_id` for deployment activities and `session_id` for session activities.